An `slws_` ID identifies a Slack workspace in the Claude Tag API (beta, Claude Enterprise organizations only), and List Slack Workspaces returns it. Send it with the settings to change. The Python request below sets the guest policy to `restrict`, so Claude doesn't answer while a guest is in a channel. Be aware that a guest policy change can end Claude's running sessions in channels that inherit it.

```python
client = anthropic.Anthropic()

workspace = client.beta.organization.claude_tag.slack_workspaces.update(
    "slws_011CZkZnWa7xPc3uJfZe5LgT",
    settings={"guest_policy": {"type": "restrict"}},
)

print(workspace.settings.guest_policy)
```